**An overload spike that no second model absorbed**

During a busy hour, a service on the Claude API receives 529 overload errors and wonders why no other model took those requests. Error statuses never hand a request to another model. That covers 529, 429 for rate limits, 500 for server errors, and 400 when input or copyright validation rejects the request. The mechanism the service was counting on is fallback, and it responds only to a safety classifier's refusal (`stop_reason: "refusal"`, status 200). Refusals in an excluded category are also left without a retry by server-side fallback.